**Q: I'm new to Claude Code. How do I get the `eval-audit-and-sweep` skill to check my own evals?**

Open Claude Code inside your eval repository with the skill installed, then paste the prompt from the README of Anthropic's "Picking the Right Model" workshop:

> Use the eval-audit-and-sweep skill to audit this eval suite. Walk through task design, harness design, metrics hygiene, and grader design, cite specific files and task IDs, and offer to fix anything small you find.

This runs the skill's audit phase. The wording asks Claude to go through all four areas, to point at particular files and task IDs in your suite, and to offer fixes for small problems it comes across.